**Sending a saved MCP message in Claude Code**

*Q: A teammate says our MCP server has a saved message for booking rooms, which sounds great, but I can't find it in Claude Code. Also, the date changes every time, so am I stuck with fixed wording?*

That saved message is what MCP calls a prompt. In Claude Code, type / and pick the prompt from the list of commands, and Claude Code adds the saved message to the conversation. The @ key is for resources, which are data you attach to a message you write yourself. As for the changing date, fixed wording isn't the only option: an MCP prompt can have blanks for short values, and a date is exactly that kind of value.